Hannah, a backend developer at a property management company, has indexed tenant handbooks with LlamaIndex in Python. She has an index object, but she has no object that accepts a question yet, and she wonders whether she must wire retrieval and Claude together by hand.

The Claude Cookbook notebook "RAG pipeline with LlamaIndex" (March 1, 2024) creates a query engine, the object that questions are sent to, directly from the vector index. It calls `as_query_engine` and sets `similarity_top_k` to 3:

```python
index = VectorStoreIndex.from_documents(documents)
query_engine = index.as_query_engine(similarity_top_k=3)
```

Here `VectorStoreIndex` comes from `llama_index.core`, and `documents` are the loaded files. The notebook has already assigned Claude Opus 5.5 to `Settings.llm` and a Hugging Face embedding model to `Settings.embed_model`, and it passes no model on this line. Hannah can then call `query_engine.query(...)` with a tenant's question.